**Q: Once console reads are on in Claude's browser toolset, do I resend the full log on every call?**

No. Both diagnostic members of `browser_toolset_20260801` on the Claude API report only what the tab accumulated since the previous read, one entry per line. `read_console` covers log, warning, and error lines. `read_network` covers requests, giving method, URL, status, MIME type, and timing. Your application gathers this data from its own browser, so it has to track what each tab has already reported. Neither member is offered to Claude until you enable it in the toolset entry:

```json
{
  "type": "browser_toolset_20260801",
  "configs": {
    "read_console": { "enabled": true },
    "read_network": { "enabled": true }
  }
}
```